**Our leadership came out of 2025 nervous about the AI money we'd already spent. What does Quantium think goes wrong in these cases?**

Asked by Anthropic about that worry, Quantium's Justin Spratt described a lot of C-level anxiety about pilots that didn't translate into value. In some cases, he said, big deals landed inside enterprises without execution plans or transformation roadmaps, and people had not been brought along far enough to extract the economic value. His argument was that "AI moves at the speed of culture" and that the rate-limiting factor at scale is change management, not technology. Spratt said that is why Quantium rolled Claude across its own organization first, and why leadership role-modeling and training sit at the centre of its client work.